# Questions and answers: launching a Rust MCP server from Claude for Desktop

These answers apply to the Rust weather server, a Model Context Protocol (MCP) server built on the `rmcp` crate in the MCP tutorial for revision 2026-07-28.

**Which transport does the server use, and how does it start?**
It runs over stdio. The `main` function creates the `Weather` struct that holds the tools, serves it, and waits:

```rust
#[tokio::main]
async fn main() -> Result<()> {
    let service = Weather::new().serve(stdio()).await?;
    service.waiting().await?;
    Ok(())
}
```

**Which file does Claude for Desktop execute?**
It executes the compiled binary. The command `cargo build --release` produces it at `target/release/weather`.

**How does the app learn about that binary?**
Servers are listed under the `mcpServers` key of `claude_desktop_config.json`. Until at least one of them is properly configured, Claude for Desktop shows no MCP UI elements.

**What does an entry look like on macOS or Linux?**
It consists of a name and a `command`. This one declares a server called "weather" and tells the app to launch it by running the given binary:

```json
{
  "mcpServers": {
    "weather": {
      "command": "/ABSOLUTE/PATH/TO/PARENT/FOLDER/weather/target/release/weather"
    }
  }
}
```

**Can `command` be just `target/release/weather`?**
No, the path has to be absolute. To find the project's location, go to its directory and run `pwd` on macOS or Linux, or `cd` in Windows Command Prompt.

**What changes on Windows?**
The file name gains the `.exe` extension, and the separators in the JSON string must be either double backslashes (`\\`) or forward slashes (`/`):

```json
{
  "mcpServers": {
    "weather": {
      "command": "C:\\ABSOLUTE\\PATH\\TO\\PARENT\\FOLDER\\weather\\target\\release\\weather.exe"
    }
  }
}
```